**Exported an OAuth token, service account calls still rejected**

*I logged in with `ant`, exported `ANTHROPIC_AUTH_TOKEN`, and `ant beta:organization:service-accounts list` is still refused. My shell profile also sets `ANTHROPIC_API_KEY`, if that matters.*

It matters. When both variables are set, the SDK and the CLI use the API key, and the Claude Admin API's service account endpoints at `/v1/organizations/service_accounts` are OAuth-only. They require an `org:admin` bearer token and reject API keys, admin keys included.

```bash
unset ANTHROPIC_API_KEY
ant beta:organization:service-accounts list
```

Check too that the token came from a login with `--scope "org:admin"`. Tokens are short-lived, so re-export on a 401. The available operations are `create`, `list` and `archive`, both in the CLI and on `client.beta.organization.service_accounts` in the Python SDK.